**How to compute Claude Code managed settings with a `policyHelper`**

A static file gives the same policy every time. To derive policy from device posture, identity or a remote service, deploy an executable and name it in the `policyHelper` managed setting. Claude Code runs it before accepting the first prompt and uses the settings it emits as the session's managed settings.

1. **Write the executable.** Claude Code passes it no arguments, sets `CLAUDE_CODE_VERSION` in its environment, and reads a JSON envelope from stdout, up to 1 MiB.

2. **Wrap the settings in `managedSettings`.** This minimal helper denies reads of one directory:

```sh
#!/bin/sh
cat <<'EOF'
{
  "managedSettings": {
    "permissions": { "deny": ["Read(//etc/secrets/**)"] }
  }
}
EOF
```

Without the wrapper, a bare settings object parses, applies nothing and raises no error. When such a helper exits `0`, the other managed sources apply as usual.

3. **Register the helper.** The value is an object with `path`, `timeoutMs` and `refreshIntervalMs`. Put it in the macOS plist, the Windows HKLM registry or `managed-settings.json`:

```json
{
  "policyHelper": {
    "path": "/usr/local/bin/claude-policy",
    "timeoutMs": 5000,
    "refreshIntervalMs": 300000
  }
}
```

This configuration allows the helper 5 seconds and re-runs it every five minutes. On Windows, `path` must be a drive-letter or UNC path that ends in `.exe`, so a shell script like the one above does not qualify there.

4. **Turn it off when it is no longer needed.** The key is unset by default, which means that no helper runs. Removing it from the source that sets it disables the helper.